Counting the line items in a hosting estimate for a marina's berth-scheduling agent, an engineer assumed that one installer would bring up everything, storage included. The estimate had no database in it.

Self-hosted Claude Managed Agents can run its whole stack on a Kubernetes cluster, and the release archive ships two Helm charts for that purpose. The `cma-server` chart goes into the namespace `cma-server`. The `cma-sandboxes` chart, which covers the sandbox pods where the agent's tools run, goes into the namespace `cma`.

Neither chart contains PostgreSQL. The database stays outside both, so the marina's estimate needs a separate line for PostgreSQL 16 or later that the cluster can reach. The engineer also needs the archive itself. Access to self-hosted Claude Managed Agents is requested through the Anthropic account team.